Overnight, an on-call engineer named Grace is paged because a download that used to work for an older version of a list now fails with a 404.

The response from the Claude API's beta Eligibility Lists endpoints carries the error code `eligibility_list_file_retired`. This code comes with HTTP status 404 and means that the version's file has been retired. Its details object is `BetaEligibilityListFileRetiredErrorDetails`, whose `error_code` field holds `"eligibility_list_file_retired"`.

The remedy is to list the versions again and download the newest:

```
GET /v1/user_profiles/eligibility_lists
GET /v1/user_profiles/eligibility_lists/{eligibility_list_id}/content
```

Since versions of an eligibility list are returned newest first, Grace takes the `id` of the first result and uses it in the download path. Both calls are open only to platforms that Anthropic has approved for this.